# Briefing: limits on evidence gathering in Clinical Trial Forecast

**Subject.** Clinical Trial Forecast, a skill in Anthropic's anthropics/life-sciences GitHub repository, divides a forecast among sub-agents. Its file reference/sources.md states which sources each step may use.

**Who decides.** The person settles data access at launch. A run may rest on its own files, on outside tools the person allowed, or on both together.

**Which outside tools count.** Only those quoted in the sub-agent's brief under "Data access the person allowed" may be used. The candidates are a registry or literature connector of the person's organization and the task's web search and web fetch, only where the person said the organization permits them for this work. Having an extra tool does not make it usable: the skill says to use exactly the allowed ones.

**No web access from code.** The skill prohibits reaching websites with curl, python or any other command, so outside material arrives only through the allowed tools. Local commands remain available for files. Where the prompts say Read, Grep and Glob, they mean the sub-agent's own file tools, or bash with cat, grep and ls if it has none.

**No memory dressed as evidence.** A sub-agent must never fill a gap from memory as if it came from a source. It describes what is missing in the gaps field and, when a specific paper would settle the point, in paper_requests.

**Trial ids must be observed.** The registry search step records only ids that appeared in a tool result, with their origin in `"source"` and the registry's count in `"total"`. The skill notes that web_search on its own cannot list a registry search completely, and reserves it for runs with no registry route whose brief says to build the list from web search.